**Q: What format for passing retrieved docs to the Claude API? Python.**

Use one search result block per document. It has five fields: `type` is `"search_result"`, `source` says where the document lives (such as its web address), `title` is the document's title, `content` is a list of text blocks holding the document's text, and `citations` turns citations on. Here is a help center article as a Python dictionary:

```python
{
    "type": "search_result",
    "source": "help.example.com/returns",
    "title": "How to return an item",
    "content": [
        {"type": "text", "text": "Start a return from the Orders page. Returns are free."}
    ],
    "citations": {"enabled": True},
}
```

Claude cites a search result only when citations are enabled on it. The API returns an error if some search results have citations enabled and others don't.